**`claude_code_key_creator_not_member` and `organization_on_hold`**

`claude_code_key_creator_not_member` and `organization_on_hold` are the two error codes listed specifically for the Claude API's Delete a Message Batch endpoint, `DELETE /v1/messages/batches/{message_batch_id}`. Both arrive with HTTP status 400. The code is the value of `error.details.error_code` in the response body. These two aren't the only possible failures, since any Claude API method, this one included, can also return the general HTTP errors.